# What the TypeScript Agent SDK installs and how it runs Claude Code

The TypeScript Agent SDK lets a program drive Claude Code from code. One command adds it to a project:

```bash
npm install @anthropic-ai/claude-agent-sdk
```

Along with the library, the install delivers a native Claude Code binary built for your platform. The binary ships as an optional dependency with a platform-specific name, such as `@anthropic-ai/claude-agent-sdk-darwin-arm64`. Because it arrives with the SDK, most installs do not need Claude Code installed separately.

Bundling also ties the two version numbers together. The SDK version tracks the version of the Claude Code binary inside it: SDK v0.3.191 bundles Claude Code v2.1.191. The last number, the patch number, is the one to compare. When an SDK feature requires a given Claude Code version, you need the SDK release whose patch number is the same or later.

The primary function for interacting with Claude Code is `query()`. Its signature is:

```typescript
function query({
  prompt,
  options
}: {
  prompt: string | AsyncIterable<SDKUserMessage>;
  options?: Options;
}): Query;
```

The function takes one object. Its `prompt` field is either a string or an async iterable of `SDKUserMessage` values, and its `options` field may be omitted. Calling `query()` creates an async generator that streams messages as they arrive, so a program reads the result with `for await`:

```typescript
import { query } from "@anthropic-ai/claude-agent-sdk";

for await (const message of query({ prompt: "Hello" })) {
  console.log(message);
}
```